**Q: Which conversation states make a compaction request fail on the Claude Messages API? I'm writing error handling for a long-running agent.**

Three codes relate to the conversation itself. Each comes from `POST /v1/messages` with HTTP status 400, in `error.details.error_code`:

- `compaction_incomplete_turn` appears when the compaction request ends on an `assistant` turn that is not finished.
- `compaction_nothing_to_summarize` appears when `messages` contains no `user` or `assistant` content to summarize or adopt.
- `compaction_too_many_tool_references` appears when the conversation references more distinct tools than a `compaction` block can record.

The third one depends on the number of distinct tools that the conversation references, so it is the one to watch in an agent with a large tool set. Since all three share a status, branch on the code.